A wait of up to 60 seconds followed by a `529` error is how a self-hosted Claude Managed Agents server responds when load keeps it from finishing a list request. Lower concurrency and smaller page sizes both ease the pressure on the server. For the failed request, the time to wait before trying again comes from the `retry-after-ms` header.